A code-review comment on a wedding-planner chatbot suggests building the scope string from `AZURE_CLIENT_ID`, "since we already have the client ID in the environment." The bot runs on Azure Kubernetes Service with Entra Workload Identity and gets a Microsoft Entra token to exchange for Claude API access through Workload Identity Federation.

The suggestion confuses two different client IDs, and one must never stand in for the other:

```python
"client_id": os.environ["AZURE_CLIENT_ID"],
"scope": "api://<APP_ID>/.default",
```

`AZURE_CLIENT_ID` says who is calling. It is the managed identity's client ID, injected into the pod by the `azure-workload-identity` webhook. `<APP_ID>` says whom the token is for. It is the client ID of the app registration representing the Claude API audience, and the scope `api://<APP_ID>/.default` asks Entra for a token addressed to that audience.